**Q: Is it true that Vibecode's idea came from watching Claude build websites, not mobile apps?**

Yes, that matches Anthropic's case study on the company. Vibecode's work with Anthropic began when its founding team observed early Claude models, Sonnet 3.5 through 3.7, generating high-quality web applications. The founders drew an inference from what they saw: if Claude could build for the web, it should be able to build for mobile too. Vibecode went on to create a platform where people design, build, and publish mobile apps from their phone through conversation with Claude, without writing code.